**How to check a marketing-monday brief against the skill's rules**

An owner who receives the weekly growth brief from marketing-monday, a skill in Anthropic's Small Business plugin, can test it against the instructions the skill gives Claude.

1. **Look at the revenue figure.** It should not include forecast value from the CRM, the tool that tracks deals. The skill's principle is that deal values are hopes and invoices are facts.

2. **Trace attribution and competitor claims.** Claude is told not to invent credit for a result or a move by a competitor. The skill singles these out because both get repeated to other people.

3. **Confirm that no review reply was posted without approval.** Each public response needs its own per-review approval.

4. **Confirm that no win-back message went out.** Sending those is the job of the `/reactivate` command and is barred from this one.

5. **Confirm that prices and campaigns are untouched.** On competitor intel, the skill's instruction is "Recommend and stop."

6. **Check the format.** Besides the chat page, the brief should arrive in the form stored as `Output preference` in the `## Business context` block, a rule set in the plugin's shared style guide at `shared/artifact-style.md`. The skill never defaults to a markdown file. A preference of "Best for skill" should produce the visual artifact, an HTML page, because a weekly brief is scanned and not filed.

Steps 3 to 5 correspond to what the skill calls approval gates, the limits it says must hold on every run.